**The Claude Code CLI as an alternative to Claude Desktop on Linux (beta)**

The Claude Code CLI, the command-line way to run Claude Code, is the alternative for anything not yet available in the Claude desktop app on Linux (beta). It runs the same Claude Code engine as the desktop app and supports a wider range of Linux distributions. While the desktop beta supports Debian-based systems only, the CLI is what to run on distributions that aren't Debian-based, such as Fedora or Arch.